**Choosing the message for a finished background job**

When slow work completes, look at what Claude returned last. If it requested tools, add the job's outcome next to the results for those requests in the same `user` message. If it ended its turn with a non-empty response, the outcome can stand alone:

```json
{
  "role": "user",
  "content": [
    { "type": "tool_result", "tool_use_id": "toolu_01", "content": "Job 12 has finished." }
  ]
}
```

An empty response is the exception to sending it alone. On the Claude Messages API, this block is an async tools late result.